Spans are arriving from the Claude API, but none of them include the prompt or the model's response. If the OpenTelemetry destination (the configured endpoint for span export) is already set to send that content, consider whether your organization has a data-handling restriction with Anthropic under HIPAA or FERPA. A restriction of either kind is a possible explanation for missing text on a destination that uses **Full content**.